Before quoting a client, a freelancer building a tender-summary tool on Claude Fable 5.1 needs a cost sheet. Her draft has one cell for tokens in and one for tokens out, yet the tool also reuses a long prompt and has an overnight job that nobody waits on.

Claude Fable 5.1 has five rates, each per million tokens:

| Item | Price |
| :-- | :-- |
| Input | $10 |
| Output | $50 |
| 5-minute cache write | $12.50 |
| 1-hour cache write | $20 |
| Cache read | $0.25 |

The last three rows belong to prompt caching, where the reused prompt is written to a cache and later read back. The overnight job fits the Batch API, which takes 50% off input and output. A night of 2 million input tokens and 400,000 output tokens costs $40 at base prices and $20 as a batch.